**Does an `ant` admin login stay inside one terminal?**

*I figured `ant auth login --profile admin --admin` only affects the tab I ran it in. My other tabs are untouched, yes?*

They are affected. That sign-in makes `admin` the active profile of the `ant` CLI, and your other shells use it too. Until you switch back, clients there that rely on the active profile can run as an admin, able to make changes across your whole Claude organization rather than in one workspace.

Profile switching also doesn't neutralize the admin shell. Where `ANTHROPIC_AUTH_TOKEN` is exported and `ANTHROPIC_API_KEY` is unset, the SDK and the CLI send the exported token on every call, whichever profile is active. Keep a shell for administration only, and clean up when finished, including restoring your earlier active profile.